Keeping customers' data within the company's own control, while having straightforward access to Anthropic's foundational models, is what LaunchNotes prizes most in its Claude setup, according to CEO Tyler Davis. In his words, "This means we can focus on building a great user experience while ensuring our data privacy and security are sound." The service Davis credited with this, in Anthropic's case study on LaunchNotes, is Amazon Bedrock.